**Q: When the analytics contradict the interviews, Anthropic's synthesize-research skill just goes with the numbers, doesn't it?**

A: No. The `synthesize-research` skill in Anthropic's product-management plugin says that quantitative and qualitative sources may tell different stories, and it calls this "signal, not error." It tells Claude to run three checks. One is whether the disagreement comes from different populations being measured. Another is whether stated preferences, as captured in a survey, differ from actual behavior, as shown in analytics. The last is whether the quantitative question captured what it was thought to capture. The skill's instruction is to report the disagreement honestly and investigate further rather than choose one source over the other.